Priya maintains the booking app for a chain of yoga studios. Over one afternoon she needs three different things from Claude: help opening a problem, a progress note an hour later, and a review document once the fix holds.

The incident-response skill in Anthropic's Engineering plugin has a mode for each:

```
/incident-response new [description]     # Start a new incident
/incident-response update [status]       # Post a status update
/incident-response postmortem            # Generate postmortem from incident data
```

She begins with `new` and a description of the failure. Later she runs `update` with the current status. When the problem is resolved, `postmortem` generates the after-the-fact review from the incident data and is shown with no argument.

If Priya forgets the mode and types only `/incident-response`, the skill tells Claude to ask what phase the incident is in.